`storage_not_ready` is an error code that the Messages API can return with a 503 status for a workspace on customer-owned storage under Enterprise Frontier Safeguards (EFS, beta) on Claude Platform. You may meet it while sending test requests to confirm that data reaches the bucket in your cloud account. If it appears, try again in a minute. Send those test requests with a credential for the workspace that you are testing.